**Old Secret: off limits for rollbacks after revocation**

The old Secret is the Kubernetes Secret that held a Claude Enterprise MCP tunnel's connect token before you stored a replacement in a new Secret. Once the Owner revokes the old token, that Secret contains a revoked credential. Don't roll the install back to any revision that names it. Timing decides this: before revocation, setting the old name again in `tunnel.connectTokenSecret` is the fallback when new pods don't become Ready, but after revocation the old name must not return through a rollback.